"Mapping automation opportunities" is an exercise in Claude Academy's course AI Fluency for Small Businesses, found in the lesson "Tying it all together". It helps learners identify which repetitive tasks in their business are good candidates for AI automation. The exercise has three parts. Part I audits repetitive tasks, Part II categorizes them by AI-appropriateness, and Part III prioritizes a single task to automate.